`Anthropic\Beta\Messages` is the Claude PHP SDK namespace that holds the event and delta classes for streams from `$client->beta->messages`. The class names there carry a `Beta` prefix. They take the place of the unprefixed classes in `Anthropic\Messages`, such as `RawContentBlockDeltaEvent` and `TextDelta`, which are used with streams from `$client->messages`.